**Handover note: you now own customer relinks**

Welcome to the rotation. Our app bills customers through Linked billing, in the Claude Platform OAuth beta. Every customer on your list approved `offline_access`, so each connection (the record joining their Claude organization to their user profile with us) has a refresh token.

Two triggers can go on your calendar. A refresh token has a 1-year expiry, and we relink the customer as it gets close. The other trigger is a change of our operator service account, which calls for a relink of each customer whose OAuth tokens we use.

Another trigger arrives unannounced: a refresh returns `invalid_grant`, or a refresh fails and our code stops refreshing that customer. Hold off on relinking at that point. Rule out a suspension and a cause on our side first, and go ahead only when both are excluded.

Please never start a relink unscheduled. Billing through the connection is down from the moment of the unlink until our new code exchange succeeds. Find someone who has the Admin or Billing role in the customer's organization, and settle on a time with them beforehand.

At that time, work in this order:

1. Look at the profile. If it reads **Linked**, unlink the customer.
2. Send the customer to approve, using the user profile that they already have and the same scope as before, `offline_access` included.
3. Replace the stored `connection_id` and OAuth tokens with the new values.

You are finished when the profile reads **Linked** again.